An engineer on a warehouse inventory agent is writing a spreadsheet macro to work out, per session, when the model's earlier reasoning started getting discarded and how much was lost.

The agent runs on Claude Fable 5.1, whose preserved thinking check rejects replayed `thinking` blocks after an earlier part of the conversation changes. The probe script `drop_block_probe.py` already produces this summary by replaying captures in `drop_block` mode, where failing blocks are dropped:

```text
python3 shared/preserved-thinking-migration/drop_block_probe.py captures/ --yes --json probe.json
```

The probe identifies each dropped block by the block itself, so a block that moves is not counted twice, and it keeps the path in the record. For every conversation it reports `first_break_turn`, `distinct_dropped_blocks` (the turns of reasoning lost) and the patterns seen. Each replayed request is billed.